**Q: I'm drafting a `claude-cli://` link for our runbook and I'd rather not publish a test page just to click it. Is there a quicker way to try it?**

You don't need a page. A Claude Code deep link, which is a `claude-cli://` URL that opens Claude Code in a new terminal window, can be tried in two ways without publishing it. One is to paste it into your browser's address bar. The other is to open it from the shell by passing the link to your operating system's URL-opening command. On macOS that is the built-in `open` command:

```bash
open "claude-cli://open"
```

Swap in your full link with its parameters. Both routes depend on the `claude-cli://` handler, which Claude Code registers after you send a prompt in an interactive session on that machine.